A data team's Claude-powered survey-coding tool is pure Python, and the machine has neither `node` nor `bun`. The claude-api skill's eval runner template, `runner-scaffold.mjs`, needs one of those runtimes, so the team expects to have to install one.

No installation is needed. This situation is common in Python-only projects, and the runner, the program that executes and grades each case, can be written in the project's own language against the same output contract:

- `results.jsonl` rows holding per-case results
- `traces/<id>_rep<k>.json` holding each case's transcript per repetition
- `errors.jsonl`
- directories named `baseline` or `v<N>`, such as `v1` and `v2`

The skill's `shared/evals/report/SCHEMA.md` is the field reference for the output. A coding agent in this position writes the Python runner, keeps the scaffold's properties, and does not ask the team to install a JavaScript runtime.